**New key sees one organization, old key saw them all**

**Q:** I recreated our Admin API key in claude.ai, but it only covers my organization. The old one read every organization under our parent. Why?

**A:** Keys created in claude.ai cover your own organization only, while existing cross-organization keys keep their wider access. A replacement with that reach requires a parent organization that is enrolled in Centralized Management and includes a Claude Enterprise organization. If yours qualifies, create the key at https://admin.claude.com/api-keys, under **Identity and access**. Compliance API scopes need a parent organization owner; group scopes only need an owner or admin. Otherwise, create a key in each organization.

If the old key had `read:org_audit`, select `read:compliance_activities`, `read:compliance_user_data`, `read:compliance_org_data`, and `read:rbac_groups`. Reading members, invites, or custom roles also takes a `read:members` key in each organization.